Priya runs an internal agent that checks hundreds of order records for a logistics team. Each lookup comes back in full, and after a few dozen calls the model's context is crowded with rows it will never use. She wants the agent to sift the records and keep only the handful that matter.

Programmatic tool calling is the pattern Anthropic offers builders of Model Context Protocol (MCP) clients for this. An MCP client is the agent side that connects to servers exposing tools and data. With programmatic tool calling, tool results are processed inside a code-execution sandbox and are not handed back raw to the model. In code, the agent can loop over calls, filter what returns and aggregate it. Only the final output enters context, so Priya's model sees the short result and none of the intermediate rows.